**Prompts, responses and tool data in exported spans**

Model prompts, model responses, tool inputs and tool outputs are the four things that make up "content" when a telemetry destination limits how much an exported span can hold. The size limit that applies to them is measured in bytes per span. The Anthropic Terraform provider shows it in the `anthropic_telemetry_destinations` data source as the read-only Number `items.traces.max_content_bytes`.

```
items.traces.max_content_bytes   # limit on prompts, responses, tool inputs, tool outputs
```